The founder of a language-tutoring app sees the Claude API bill climb while the error dashboard stays green. Every lesson request succeeds. The team's alerts cover only failed calls, so nobody was paged.

This matches the costliest way that prompt caching fails in production. Prompt caching reuses a stored prompt prefix at a lower price. When it stops hitting, requests keep succeeding, no error is returned and nothing announces the change. The bill is simply higher.

The only ground truth that caching works is the `usage` object on each response. The team should record `cache_read_input_tokens` (tokens served from cache), `cache_creation_input_tokens` (tokens written to cache) and `input_tokens` (tokens processed uncached at full price). A successful response says nothing about cache hits. Reads stuck at zero across repeated lesson requests with identical prefixes show that something is invalidating the cache.